# Decision guide: choices for a business development team starting with Claude

The answers below come from John Albert, a business development rep at Anthropic, whose August 7, 2026 article describes his team's use of Claude. A skill here means a reusable workflow set up in Claude, such as one that drafts replies or researches accounts.

**Workflows first, or a knowledge base first?**
The knowledge base. Albert advises collecting the team's repeatedly answered questions and its best answers into one external-facing document before building workflows.

**Write that document by hand, or have Claude draft it?**
Hand-writing is optional. Claude can build the first version if the team points it at the relevant product docs and team channels.

**Keep a skill personal, or share it?**
Albert recommends sharing skills across the team. His own team uses adoption as the test: once it establishes that reps use a skill consistently in daily work, the skill is promoted to a shared plugin that holds the team's most-used skills.

**Tailor a shared skill to its author, or keep it broad?**
Keep it broad. A skill scoped to one rep's routine is the thing to avoid, because segments, books of accounts and workflows vary from rep to rep. Anthropic's team therefore keeps shared skills general enough to adapt to the whole team's way of working.

**What matters most at the start?**
Albert calls this his best advice: "Just start experimenting." In his view, a team gets more done as it gives Claude more context and more tools.